After a Zoom Rivet server has exposed its webhook endpoints, work remains: OAuth workloads need their tokens and state persisted, and signature verification has to be enforced. Last come monitoring failures specific to each module and rotating secrets and version in step with the changelog cadence. These are steps six and seven of the seven-step lifecycle pattern that the `rivet-sdk` skill, in the partner-built Zoom plugin for Claude, lays out.